# Scenario: two teammates, one MCP-enabled agent (Claude Managed Agents, Java)

Priya and Tom both want help from the same GitHub assistant. It is built on Claude Managed Agents, a beta feature reached through `client.beta()` in the Anthropic Java SDK, and it talks to GitHub through an MCP (Model Context Protocol) server. Each of them has a vault, the object that stores credentials for MCP server URLs.

The team needs only one agent. When that agent was created, `addMcpServer` on the `AgentCreateParams` builder received the server's name and its URL and nothing more. Credentials are never written into an agent definition, so the definition is tied to neither person. The choice of credentials is made later, when a session starts:

```java
var priyaSession = client.beta().sessions().create(SessionCreateParams.builder()
    .agent(BetaManagedAgentsAgentParams.builder()
        .id(agent.id())
        .version(agent.version())
        .build())
    .environmentId(environment.id())
    .asyncTools(BetaManagedAgentsSessionAsyncToolsEnabledParams.builder().build())
    .addVaultId(priyaVault.id())
    .build());
```

Four builder calls describe the session. The first identifies the agent by both ID and version, the second names the environment, the third passes the async tools parameters, and the fourth attaches the vault. Tom's session is the same code with `tomVault.id()` in the last call.

A session is not limited to a single vault. It can attach one or more, holding credentials for the MCP server URLs that its agent declares.

When Priya has finished, the application removes her session:

```java
client.beta().sessions().delete(priyaSession.id());
```

The method takes a session ID and belongs to `sessions()`. It should not be confused with `client.beta().environments().delete(...)`, which is a different call on `environments()` and takes an environment ID.